The Security Guidance plugin, according to its Claude marketplace listing, reviews Claude-generated code in three ways. It gives pattern-based warnings on edits. It runs a diff review on Stop that is powered by an LLM (large language model). It also has an agentic commit reviewer that catches injection, XSS (cross-site scripting), SSRF (server-side request forgery), hardcoded secrets, and 25+ other vulnerability classes.